**`events/unsubscribe` in SEP-3415**

`events/unsubscribe` is the method a client calls to terminate a webhook subscription immediately under SEP-3415, the Model Context Protocol (MCP) Events extension proposal created 2026-10-05. A webhook subscription has the server POST signed events to a callback URL under a TTL that the client refreshes. The alternative to calling the method is to stop refreshing, so that the subscription expires at its TTL. That alternative does not work for no-expiry subscriptions, which have to be unsubscribed explicitly.